Handling Office files from a script, rather than converting them, is a job for Python libraries. In a `cloud` environment of Claude Managed Agents (beta), python-pptx, python-docx and openpyxl are ready, but solely under `python3`, the default Python 3.11; a command like `python3.12` lacks them. When the task is format conversion, two pre-installed tools take over: `pandoc` for documents in general, and for Office documents, headless LibreOffice.